When a layer or artboard in Claude Design is removed by mistake with Delete or Backspace, undo with Cmd+Z on Mac or Ctrl+Z on Windows. To reapply what you undid, add Shift: Cmd+Shift+Z or Ctrl+Shift+Z. Making a second copy of an artboard or layer requires selecting it first, then pressing Cmd+D on Mac or Ctrl+D on Windows. People using a screen reader get a brief confirmation from the editor after duplicating, deleting, or undoing.